The dispatcher's environment key is the thing to check when the server-chart deployment fails during a self-hosted Claude Managed Agents database restore on Kubernetes even though the servers are ready. The dispatcher is the component that manages sandboxes. Its key might be newer than the backup, and a restore removes environment keys that were created after the backup was taken. The command that can fail this way is:

```bash
helm upgrade cma-server kubernetes/server/chart --namespace cma-server -f cma-server-values.yaml --wait
```